**Will current production load fit after the model swap?**

Not necessarily. A workload sized against the token limits of `claude-opus-5` meets smaller token limits once requests name a different model, even though the organization's tier hasn't changed. This holds at each tier, and the new model's limit is a separate one from Claude Opus 5's. Reviewing rate limits before the cutover answers the question for your traffic. The model with the separate, lower limits is Claude Fable 5.2, addressed as `claude-fable-5-2`.